A real estate newsletter generator produced an odd reply, and its developer wants to report that call to Anthropic. All he has kept is a rough timestamp and the prompt, with nothing that names the exact call.

The request ID is the value to include in such a report. In the Anthropic Python SDK, most methods, `client.messages.create()` among them, return an object with a `_request_id` property. The SDK fills it from the `request-id` response header, so he does not need to dig through headers himself:

```python
from anthropic import Anthropic

client = Anthropic()
message = client.messages.create(
    max_tokens=1024,
    messages=[{"role": "user", "content": "Draft a newsletter intro."}],
    model="claude-opus-5-6",
)
print(message._request_id)
```

A typical value is `req_018EeWyXxfu5pfWkrYcMdjWG`. Saving it beside each generated newsletter leaves him with an ID to quote the next time he reports a request.